Some request fields have to remain constant from turn to turn in a Claude Messages API Thread, and their values are stored with the Thread. To alter one, replay the entire conversation with `thread: {"type": "create"}`; otherwise keep sending what was stored. A request that sends a different value mid-Thread gets a 400 whose message lists every field that differs, under the code `thread_fingerprint_mismatch`.